What happens to a Claude Managed Agents session whose agent calls a web tool that an admin has disabled for the organization? The session keeps going, and the agent gets an error result for each call to that tool. Organization settings for web search and web fetch reach into sessions, so the agent's own tool configuration is not the only place to check when `web_search` or `web_fetch` calls fail. The switch is on the Console's Capabilities page, `https://platform.claude.com/settings/capabilities`.